The Postman connector for Claude has four tools for Postman folders, which its Claude marketplace listing gives as `createFolder`, `updateFolder`, `deleteFolder` and `getFolder`. Each name pairs one action (create, update, delete or get) with the word Folder. In the listing's tool list, the folder tools appear after the collection tools and before the request tools.